Off-boarding someone from a Claude Team or Enterprise organization takes an extra step if they used their Claude account to sign in to other apps: they need to be removed from every one of those apps. Taking them out of the Claude organization leaves the apps linked and their app accounts open. These links come from the beta feature for signing in to other apps with Claude.